An operations manager at a legal aid clinic is writing a one-page guide for volunteers. She wants a complete list of what a legal research plugin adds to Claude.

The Claude marketplace listing for Descrybe Legal Engine names 13 tools. They come with the Descrybe Connector, which gives Claude access to legal research tools for U.S. primary law:

1. `analyze_legal_question`
2. `search_cases_by_concept`
3. `search_case_text`
4. `find_case_from_reference`
5. `extract_case_references`
6. `get_case_details`
7. `get_case_pdf`
8. `get_case_passages`
9. `get_case_summary`
10. `search_laws_and_rules`
11. `check_case_status`
12. `find_cases_that_cite`
13. `verify_quote`

Her guide can pair this list with the listing's description of the work: analyzing a research question, searching and finding cases, extracting authorities from pasted text, retrieving summaries, PDFs and passages, searching statutes and regulations, checking treatment status, finding citing cases and verifying quoted language.